The credential options `api_key`, `aws_access_key`, `aws_secret_key` and `aws_profile` on the Python client for Claude Platform on AWS (beta) set an API key, an AWS key pair, or a named AWS profile. Other SDKs name them differently:

- TypeScript, PHP: `apiKey`, `awsAccessKey`, `awsSecretAccessKey`, `awsProfile`
- Go: `APIKey`, `AWSAccessKey`, `AWSSecretAccessKey`, `AWSProfile`
- Java: `.apiKey()`, `.awsAccessKey()`, `.awsSecretAccessKey()`, `.awsProfile()`
- C#: `AwsClientOptions.ApiKey`, `AwsClientOptions.AwsAccessKey`, `AwsClientOptions.AwsSecretAccessKey`, `AwsClientOptions.AwsProfile`
- Rust: `Auth::ApiKey`, `Auth::provider()` with `aws_credential_types::Credentials`, `Auth::Profile`
- Ruby: `aws_secret_access_key` in place of `aws_secret_key`